# Guarding Files and Approvals in Claude Code 2.1.314

Claude Code, Anthropic's agentic coding tool, edits files and runs commands on a developer's behalf, so its permission system determines what happens at once and what waits for a person. Version 2.1.314 tightened that system in several places.

The firmest of the new controls is a setting named `permissions.blockWritesOutsideWorkingDirectories`. Under it, three tools (Write, Edit and NotebookEdit) refuse any path that lies outside the working directories. The refusal holds in every permission mode.

A second change concerns the local copy of an organization's server-managed settings. Claude's file tools already asked before editing a user's own settings files, and as of 2.1.314 they ask before editing that local copy too. A related ordering fix applies to the `/ultrareview` command, which now checks workspace trust before it runs git. That matches what `claude ultrareview` does.

Hooks lost some authority in one specific environment. In Cowork cloud sessions running in auto mode, a hook that allows an MCP tool call is now treated as having given no answer. The decision then falls to the classifier or to a permission prompt.

The release also reworked the place where people look over stopped calls. The review tab of `/permissions` is now called Recently blocked, and its footer states what Esc will do with marked rows. The tab refuses to approve any call that the user cannot read in full, and this includes the case where the terminal is simply too short to display the whole call.